Lena keeps the software inventory for a travel company. The marketing team wants to add an advertising add-on to Claude, and her spreadsheet needs two entries: what comes in the package, and which address it connects to.

For Facebook Ads by Markifact, a plugin in the Claude marketplace, the "What's included" list has three items. The first is a connector named Markifact, which connects to api.markifact.com, and that is the address Lena records. The other two are components named facebook-ads and getting-started. The facebook-ads component is for working with Facebook Ads through Markifact. The getting-started component teaches how to use the Markifact plugin. Lena's inventory row therefore lists one connector, Markifact at api.markifact.com, and two components under those exact names.